**Finding which desktop action Claude requested**

An application reading Claude's desktop calls will find no `action` field in the `input` of these blocks, because `input` carries just the parameters for the one action. The action is identified by the block's `name`, and `"toolset_name": "computer"` accompanies it. In the block below, the request is a left click at [500, 300] with shift held:

```json
{"type": "tool_use", "id": "toolu_...", "name": "left_click", "toolset_name": "computer", "input": {"coordinate": [500, 300], "text": "shift"}}
```

This format comes from the Claude API's computer use toolset, `computer_toolset_20260801`, which models every action as a separate member tool.